**Predefined values only and Any value**

**Predefined values only** and **Any value** are the two settings between which an organization owner can switch a project tag key on the claude.ai tags page. The switch can happen at any time, so code that calls the Claude Admin API's beta project tag endpoints shouldn't store `allow_any_value` between runs. After a switch to any value, the key keeps its list, but the API doesn't return it. Values archived on that list continue to be refused.